# Writing CLAUDE.md instructions that Claude Code follows

A CLAUDE.md file is a markdown file of persistent instructions that Claude Code reads at the start of every session. Claude treats it as context, not as enforced configuration, so the wording and layout of the file affect how reliably the instructions are followed. Four qualities matter.

**Concreteness.** An instruction should be specific enough that someone could verify whether it was met.

| Vague | Verifiable |
| :- | :- |
| Format code properly | Use 2-space indentation |
| Test your changes | Run `npm test` before committing |
| Keep files organized | API handlers live in `src/api/handlers/` |

Each entry on the right names a number, a command or a directory, while each entry on the left leaves the standard open to interpretation.

**Length.** The target is under 200 lines per CLAUDE.md file. A longer file has two costs: it takes up more of the context window, and it lowers adherence to the instructions it contains.

**Layout.** Related instructions belong together under markdown headers, written as bullets. Claude finds organized sections easier to follow than dense paragraphs.

**Consistency.** When two instructions contradict each other, Claude may pick either one arbitrarily. Conflicts can span files, so a periodic review should cover the main CLAUDE.md files, any nested CLAUDE.md files in subdirectories, and the rule files in `.claude/rules/`. The review removes instructions that are outdated or that clash with one another. For example, if the root file asks for 2-space indentation and a nested file asks for 4 spaces in the same code, one of the two lines should go.